**I keep getting error 2013 from Zoom Phone. My plan is to retry with accounts I know are licensed, one admin and one regular user. Sensible?**

That matches the recommendation in the Zoom plugin for Claude. For "Zoom Phone Has Not Been Enabled" (codes `2013` and `2031`), its phone reference says to re-test with one known-good licensed admin and one known-good licensed user. The re-test is the last item in the answer pattern, following checks that `account_id` is in the Server-to-Server token request, that the token is from the expected account, that target users have Zoom Phone entitlement, and that the caller has permission for account-level Phone resources.